# One accepted risk, followed over time in Security posture results

The Compliance API endpoint `GET /v1/compliance/organizations/{organization_id}/security_posture` evaluates an organization's security controls at the time of each request. This timeline follows the automatic control `directory_sync_enabled`, whose `desired_state` is "On", after someone accepts the risk of leaving it "Off".

**While the acceptance holds.** The check fails, yet the entry has `status` `failed_check_accepted_risk` and `rating` `passed`, and its `attestation` object has `state` `in_force`. The same rating goes to `passed`, `matches_profile` and `exceeds_baseline`, where the value meets, equals or is stricter than the recommendation. The rating alone therefore cannot show that the check succeeded. On an automatic control, any attestation that the response displays is an accepted risk.

**On the end date.** The attestation loses its effect at 00:00 UTC that day. The `status` and `rating` revert to what an unattested control would get: the status that the failing check gives (`failed` or `review`), rated `failed`. The attestation object stays visible with `state` `review_due`. The date itself is not in the response. If one was saved, it is the `review_date` of the attestation activity.

**After directory sync is turned on.** The check passes, so no risk remains to accept. Two reasons apply at once, and the response reports the first in the order `check_passing`, `setting_changed`, `review_due`, which here is `check_passing`.

**A path that this timeline did not take.** An attestation on an automatic control is not in effect while the value that the check reads differs from the value it was saved on. When the check fails on a value other than the accepted one, the state is `setting_changed`. That state also covers an accepted risk that was already recorded as ended.